**An MCP server that uses OAuth client credentials in Claude Tag**

Claude needs two things to use a server like this: knowledge that it exists and how to call it, and a way for calls to exit the cloud sandbox authenticated. A custom connector for the server's host supplies the second, such as **OAuth 2.0 client credentials** with `your-mcp-host.example.com` in **Allowed websites**. The first comes from a plugin, taken from the organization's library or skills repository, with an `.mcp.json` pointing at the server URL. Admins add the plugin wherever the server should be available and the connector where the plugin applies. Claude Tag calls this **Plugin and credential**.